**The exclusion list in srt's Windows profile grant**

In Anthropic Sandbox Runtime (Windows, alpha), no path matched by the profile grant's exclusion list ever sits beneath a directory granted whole. An excluded file or directory that is deleted and created again, or replaced by a rename, therefore does not become readable. The list matches what it names and no deeper. Its embedded browser rules cover `EBWebView` and `<exe>.WebView2\EBWebView` directly in an application's directory under `%LOCALAPPDATA%\Programs` and `WinGet\Packages`. The nested `Programs\Vendor\App\EBWebView` is not matched, and is readable if `Programs\Vendor\App` is granted whole.